A karaoke app's lyric-timing tool paints a tile red the moment a helper reports trouble, and minutes later many red helpers turn out to have finished fine.

The helpers are threads of a workflow run in Claude Managed Agents (dynamic workflows, beta, header `managed-agents-2026-04-01`), where an agent-written program runs many agents. A thread's own stream can get a `session.error` of type `model_rate_limited_error` when a model request is rate limited, or `model_overloaded_error` when the model is overloaded. The error's `retry_status.type` tells how serious it is:

| `retry_status.type` | Meaning | Tile |
| --- | --- | --- |
| `retrying` | The server is retrying the request, and the thread is still working | Still active |
| `exhausted` | The thread has failed | Red |

The tool should check that field before changing color, and reserve red for `exhausted`.